# How to set up a tenant usage key and send a first request

These steps are for a tenant administrator in Claude for Government who wants a script to read usage and estimated cost across the tenant's organizations through the Analytics API. Tenant usage keys are in beta.

1. Open the tenant admin portal and go to **Settings > Config**. Under **Admin Console**, expand **Tenant usage keys**, turn its switch on, and click **Save changes**. Contact your Anthropic representative if the setting doesn't appear.
2. Go to **Settings > Admin API keys**. Under **This key can read**, select **Usage and cost reports**.
3. Type a name for the key and click **Create key**.
4. Copy the key to a safe place before clicking **Done**, because the full key is displayed only once.

Requests use the Analytics API's usual paths and headers. This one asks for each organization's estimated cost for October 2026:

```http
GET https://<claude-for-government-host>/gateway-api/v1/organizations/analytics/cost?starting_at=2026-10-01T00:00:00Z&ending_at=2026-11-01T00:00:00Z&group_by[]=organization_id
x-api-key: <your-tenant-usage-key>
anthropic-beta: analytics-usage-cost-2026-08-24
```

The host above is a placeholder. **Settings > Admin API keys** in the tenant admin portal shows your full address along with a sample curl command.

To replace the key later, rotate it, and to stop it, revoke it. Switching the **Tenant usage keys** setting off for the tenant is a different action: requests from these keys are refused, but the keys themselves are not revoked.